An escape room franchise's developer holds a freshly issued credential for the connection behind a booking assistant, and is looking for a config file to paste it into.

For Claude Enterprise MCP tunnel setup on Docker Compose, the setup token is pasted at a prompt and reaches the setup component through `API_TOKEN`. This form is used when setup needs a token or when a new one was issued. Run it in the deployment directory:

```bash
(
  printf 'Setup token: '; read -rs API_TOKEN; echo
  export API_TOKEN
  docker compose run --rm -T -e API_TOKEN setup </dev/null
)
```

Setup writes its certificate authority (CA) and the proxy's server certificate to `data/`, and keeps a CA that it finds there. The log ends with `init completed successfully`. Run it only on the first host, because on an added host it can add a second CA to the tunnel and replace that host's certificate.